An MCP (Model Context Protocol) server missing from Claude Code's `/mcp` panel may have been saved at the wrong path. Entries in `~/.claude/mcp.json`, `~/.claude/.mcp.json`, `~/.claude/config/mcp.json`, or `%APPDATA%\Claude\mcp.json` are never read. For a project-scoped server, edit `.mcp.json` at the project root. For a user-scoped server, add it with the `--scope user` flag:

```bash
claude mcp add --scope user --transport http claude-code-docs https://code.claude.com/docs/mcp
```

That command puts the entry under the `mcpServers` key in `~/.claude.json`.